Marisol wrote a release skill for her team and gave it a hook that approves the build commands the skill runs. In Claude Code's auto mode, where a classifier reviews actions instead of the user, the approvals appear to do nothing, although the same hook still stops the commands it rejects.

This is expected on Claude Code v2.1.345 or later. In auto mode, Claude Code ignores an `"allow"` returned by a `PreToolUse` or `PermissionRequest` hook that is defined in a skill, command, or subagent. A hook is a custom shell command that evaluates permissions at runtime. Hooks in those three places can still deny a call, so Marisol's blocks keep working. One kind of approval survives the limit: an `"allow"` with `updatedInput` still works for the `AskUserQuestion` and `ExitPlanMode` tools.